Apache 2.0 became the license of the Claude client SDKs and the `ant` CLI with the versions released on October 21, 2026, replacing the MIT License. The releases under the new license were Python SDK 2.0.0, TypeScript SDK 1.0.0, C# SDK 13.0.0, Go SDK 2.0.0, Java SDK 3.0.0, PHP SDK 1.0.0, Ruby SDK 2.0.0 and `ant` CLI 2.0.0. These are the same versions that send API version `2026-10-21` by default.